**How to run cleanup when a Claude Code session ends**

The `SessionEnd` hook event fires when a Claude Code session ends. It fits three kinds of job: cleanup, logging session statistics, and saving session state.

**1. Choose which endings matter.** Alongside the common input fields such as `session_id` and `cwd`, the hook receives a `reason`, and a matcher can filter on it:

| `reason` | When it is sent |
| :- | :- |
| `clear` | The `/clear` command cleared the session |
| `resume` | Interactive `/resume` switched to another session |
| `logout` | The user logged out |
| `prompt_input_exit` | The user exited with the prompt input visible |
| `other` | Any other exit reason |

**2. Register the hook.** This entry removes a scratch folder after `/clear`:

```json
{
  "hooks": {
    "SessionEnd": [
      {
        "matcher": "clear",
        "hooks": [
          { "type": "command", "command": "rm -rf /tmp/my-scratch" }
        ]
      }
    ]
  }
}
```

**3. Plan for side effects only.** A `SessionEnd` hook has no decision control. It cannot stop the session from terminating, and Claude Code discards its JSON output fields, including `systemMessage`. Write anything worth keeping to a file.

**4. Fit the work into the time limit.** The default timeout is 1.5 seconds, whether the user exits, runs `/clear`, or changes sessions with interactive `/resume`.

**5. Give a slow hook more time.** Add `timeout` to that hook's configuration. The overall time budget for `SessionEnd` hooks then grows automatically to the largest per-hook `timeout` in your settings files, to a maximum of 60 seconds. Two limits apply. Any other hook that has no `timeout` of its own stays at 1.5 seconds, and a `timeout` on a hook provided by a plugin does not raise the budget.